**Conda stopped working after I let Claude Science run code directly on Windows. Did I break something?**

No. When Claude Science code runs directly on Windows instead of in the virtual machine, Conda packages don't work yet, and neither does Claude Science's built-in R. To use either one, turn off **Run directly on this PC**, which you reach by selecting **Compute** and then your PC in a Claude desktop app chat that uses it. If your PC can't run the virtual machine, connect another machine, such as a server or lab machine.

Other tools are unreliable in direct mode too. Git and Node.js scripts may not work, and the same goes for programs that need a license server or are installed in your user folder. Python with pip packages and R scripts using your own installed R do run.